**Should my backoff loop cover the "bound to a different conversation" 400?**

*Our Claude API wrapper retries failures. For this thinking block error on Claude Opus 5.6 I plan to retry a few times, then strip the named block as the message suggests.*

Neither step gets you there. An identical resend can't work, since the history you send still contains whatever your code changed before the thinking block. And although the message tells you to remove the block, taking out only that one isn't enough.

What usually gets the conversation moving is setting `thinking.block_binding.prefix_mismatch_behavior` to `"drop_block"` with the beta header `anthropic-beta: thinking-binding-controls-2026-08-01`, which drops the invalid thinking. Remove the thinking by hand instead if you took out a secret, personal data, or injected text, or if your requests turn thinking off.